How can the idea be tested quickly, who on the team is good at what, what energizes the scientist, and what is their edge? Those four questions, together with a historical parallel such as Illumina, appear on the strategy page written with the Parameter Fixation Strategy skill from Anthropic's bio-research plugin. The parallel has three parts: what seemed limiting, how people worked within that limit, and how the lesson applies to the scientist's own project.